An airline-crew scheduling helper opens every request with a long set of rostering rules. Planners stay in one chat for days, and whenever the history is condensed, the unchanged rules get written to the cache again.

The cause is how threshold compaction (beta header `compact-2026-01-12`, Claude Messages API) meets prompt caching. The new summary is fresh content that must be written to the cache. With no additional breakpoint, this also invalidates the cached system prompt, which is then re-cached along with the summary.

Placing `"cache_control": {"type": "ephemeral"}` at the end of the system prompt caches the rules separately from the conversation. At each compaction the system prompt's cache stays valid and is read, and the summary alone is written as a new entry. The rostering rules stay cached across however many compactions a conversation goes through.